**Some features of Claude for Law School Clinics mention eDiscovery and case management systems. Do those come with it, and what happens if we have none?**

They don't come with it. Certain features of the plugin reference external integrations, namely document management, launch trackers, eDiscovery, case management and regulatory feeds, and none of these is bundled. What happens depends on your environment. If it has an MCP server, the component that connects Claude to an outside system, for one of these integrations, the relevant features will use that server. If it has none, the plugin falls back to file upload and manual workflows.